A `not_yet_available` message from the Compliance API endpoint GET `/v1/compliance/apps/sessions/local/{local_session_id}/messages` is a placeholder for a recent turn whose content storage did not return. Rechecking it requires reading the session again from its first page, because a page cursor you already hold may not return that turn again. When the content arrives, which is not guaranteed, its messages can have different `id`s from the placeholder.